**Q: I heard Claude can set up monitors through Monte Carlo, but only through one generic "create monitor" tool. Is that how it works?**

Claude can create monitors, according to Monte Carlo's Claude marketplace listing, but there are four creation tools instead of one. The Monte Carlo MCP server, the integration that connects Claude to your data & AI observability platform, lists these:

- createValidationMonitorMac
- createMetricMonitorMac
- createComparisonMonitorMac
- createCustomSqlMonitorMac

Their names correspond to validation, metric, comparison and custom SQL monitors, and all four end in the suffix Mac. Alongside them, the server offers getMonitors and getAudiences, two tools whose names indicate retrieval of monitors and audiences.